Only one Zoom Groups endpoint lacks a `:master` scope in the granular OAuth scopes reference that comes with the Zoom plugin for Claude (anthropics/knowledge-work-plugins). Every other `group:` endpoint under Zoom User appears with both an `:admin` and a `:master` scope, and none of them has a version without a suffix. The exception, whose sole listed scope is `group:write:administrator:admin`, is the endpoint "Add group admins".